**`browser_state` values are untrusted input**

A `browser_state` block is a content block that an application returns in results for Claude's browser use tool (`browser_toolset_20260801`) to report things such as tabs and downloads. Some of its values originate with the webpage. Tab titles and URLs, along with each download's `url`, `path` and `error`, must be treated as untrusted input. They fall under the tool's general rule that everything a page supplies is untrusted, even when the application is the one reporting it.